The role digest in the Terraform file for a Claude Enterprise Frontier Safeguards (EFS) Amazon S3 bucket is a 20-character string in the IAM role names, derived from `organization_id`, `user_profile_id` and `bucket_name`. If either id changes, a later apply stops and says why. Forcing the change replaces the roles, and once "Test setup" has passed in the Claude Console, Anthropic can then no longer reach the bucket. Re-apply with the same region and values. Only `review_expiry_days` may differ, along with `transcripts_expiry_days` when Anthropic gives another number.